**The `x-should-retry` response header, as read by the Anthropic Python SDK**

`x-should-retry` takes priority over the HTTP status code when the Anthropic Python SDK decides whether to resend a Claude API request. The header holds `true` or `false`, and the SDK follows that value whenever a response includes it. A second header, `retry-after`, governs timing: the SDK waits as long as it says before the next attempt, or else it pauses using a short exponential backoff.